Where does the configured number sit when a proxy reads a Claude organization's limits as JSON? It sits two lists deep. The outer list holds one object per rate limit group, each with five fields: `id` (for example `rlt_01NwFawrTvAijwqn8AjKVBPS`), `type` set to `rate_limit`, `group`, `models` and `limits`. The inner list, `limits`, holds pairs such as `{ "type": "requests_per_minute", "value": 4000 }`. That outer list is `data`, and together with `next_page` it forms the response of `/v1/organizations/rate_limits` in the Rate Limits API, which needs Admin API credentials. Anthropic's example fits on one page and shows `"next_page": null`.